The front desk at a dance school has one receptionist, Aisha, who juggles parents' details, message threads, trial-class bookings and families who might enroll. She wants a single helper across that daily mix. In the AI CRM by MakeBox plugin from the Claude marketplace, the item that spans it is ai-crm-operator. It assists with contacts, conversations, scheduling, opportunities and supported workflows in an authorized MakeBox CRM location. Aisha's parents' details are contacts, her message threads are conversations, her bookings are scheduling, and her prospective families are opportunities. Two limits are part of the description: the location must be authorized, and help with workflows extends to the supported ones. The school gets ai-crm-operator by adding the plugin, since it is one of the included items.